The beta `compact-2026-09-04` turns on background compaction, where Claude writes a conversation summary while new turns continue on the full history. Six platforms offer it, all with beta status: the Claude API, Amazon Bedrock, Amazon Bedrock `bedrock-runtime`, Claude Platform on AWS, Claude Models on Google Cloud (Google managed) and Microsoft Foundry. One of them has an extra condition. On `bedrock-runtime`, access is through the InvokeModel API, and the beta must be sent in the request body.